# Questions and answers: can a key already in Azure Key Vault serve as a Claude CMEK key?

**Is a brand-new key mandatory?**
No. Claude's customer-managed encryption key (CMEK) feature accepts a key that already exists, on two conditions. It must be a supported type (256-bit `oct-HSM`, or `RSA-HSM` or `RSA` at 3072 bits or larger), and it must carry the organization tag.

**What is the organization tag?**
It is the key tag `anthropic-org-<ORGANIZATION_UUID>=true`, where the placeholder is the Anthropic organization ID in lowercase, without the `org_` prefix. An untagged key fails verification in Claude.

**Which command adds it?**
Run this in the Azure CLI or Cloud Shell, from an address the vault allows if its network default action is `"Deny"`:

```bash
az keyvault key set-attributes \
  --vault-name <your-vault-name> \
  --name <your-key-name> \
  --ops wrapKey unwrapKey \
  --tags anthropic-org-<ORGANIZATION_UUID>=true
```

**Does it change anything else?**
Two things. The key's operations are restricted to `wrapKey` and `unwrapKey`, and the tags on the current version are replaced. Any tag worth keeping has to be repeated in `--tags` as `name=value`.

**Is the Azure work finished after tagging?**
Not yet. Anthropic's service principal, `anthropic-cmek-client-us`, still has to be created, and it still needs the **Key Vault Crypto Service Encryption User** role on that specific key:

```bash
VAULT_ID=$(az keyvault show --name <your-vault-name> --query id -o tsv)

az role assignment create \
  --role "Key Vault Crypto Service Encryption User" \
  --assignee-object-id <sp-object-id> \
  --assignee-principal-type ServicePrincipal \
  --scope "${VAULT_ID}/keys/<your-key-name>"
```

**Where does `<sp-object-id>` come from?**
It is the `id` returned by `az ad sp create --id 8635ae1a-3e5d-44e8-a4ed-e0f614466f87`, the command that creates the service principal.